Hostinger Connector, a plugin for Claude Code, has no commands to memorize. According to its marketplace listing, the user describes the goal and Claude picks the right tool or deployment skill. The listing suggests prompts such as "deploy my static site to Hostinger", "deploy this Next.js app to example.com", "create an A record pointing example.com to 1.2.3.4" and "show VPS metrics for the last 24 hours".